`search_photos`, `search_illustrations`, `search_collections`, `search_users`, `search_related` and `search_by_image` are the six tools of the Unsplash plugin for Claude whose names begin with `search_`. A seventh tool, `upload_image_for_search`, accompanies them. All seven appear in the tool list of the plugin's Claude marketplace listing, which presents the plugin as a way to find and use high-quality, free images from Unsplash.